A procurement officer is used to developer tools that cost the same amount every month. She wants to understand why the Claude Code figures from engineering move around and what drives them.

Kashyap Coimbatore Murali's Claude Code ROI guide explains that, unlike fixed subscription tools, Claude Code has variable costs based on usage patterns. The telemetry metric that shows those patterns is `claude_code.token.usage`, which the guide breaks down three ways:

- Input tokens: code the user provides for analysis
- Output tokens: code Claude generates
- Model type: different models have different costs

Two developers can therefore produce different costs depending on how much code they supply, how much Claude writes back and which model they use. The guide also distinguishes API users, who pay per token, from Pro and Max subscription users, who pay a monthly price.